**Q: Our draft architecture has an intent classifier up front, a fixed reasoning pipeline, and an orchestrator over everything. I assumed that's the standard shape for a serious agent. Is it?**

It is common, but Anthropic suggests much of it may be unnecessary. In "Building agents: When to fold subagents into your main agent loop" (October 22, 2026), Anthropic says it often sees proposed designs follow a familiar progression: an intent classifier, a fixed multi-step reasoning pipeline, user-segment buckets, separate recommendation branches, and a multi-agent orchestrator on top. The feedback in these cases is often that most of the structure was doing work the model no longer needed done for it. A far smaller design would cover most of the use case: one clear system prompt, 4-5 thin data tools, and firm output guardrails.